**About to refactor the service that wraps our Managed Agents agent. The agent kicks off workflow runs on its own. Anything to do before I start editing?**

Read the workflow that the agent wrote. With dynamic workflows in Claude Managed Agents, the agent writes a workflow, and that workflow starts the run's agents, which are what spend tokens. The advice applies whether you plan to change the agent itself or only the application code around it, as in your refactor: look at the workflow first, then edit.

One caution on cost: reading the workflow is a paid model call. It differs in that respect from pulling a Usage and Cost Analytics API report, which consumes no tokens, so get the spend approved before you make the call.